**Before our team relies on the progress pane in the code-modernization plugin: which Claude Code version has it been run on, how is it tested, and could an upgrade affect it?**

According to the plugin's hooks README in anthropics/claude-plugins-official, the live progress pane has been run on Claude Code 2.1.280. Its tests run on the engine's own test kit, with this command:

```sh
claude plugin test .
```

An upgrade could affect it. The pane is built on Claude Code's function hooks, which are early access and off by default, and the README warns that "the hooks are written against a feature that may change between releases."